Users of Claude Desktop on 3P can sign in to AWS from within the app, with no AWS CLI required, starting with version 1.6259.0. Four keys are configured together for this. The IAM Identity Center home region goes in `inferenceBedrockSsoRegion`, the 12-digit AWS account ID assigned to users there goes in `inferenceBedrockSsoAccountId`, and the role name goes in `inferenceBedrockSsoRoleName`. All four are consent-required, so bootstrap-delivered values can wait on the user's approval. The string key that turns on in-app sign-in, labeled "AWS SSO start URL", is `inferenceBedrockSsoStartUrl`.